Bristol Myers Squibb (BMS) set a company-wide goal for its use of Claude: make decades of siloed data instantly accessible and actionable, no matter where it lives or which function owns it. Anthropic's customer case study says that with Claude, BMS researchers could query, work with and analyze company data directly, instead of relying on dashboards built by internal teams.